**Decision guide: Amazon Bedrock or Claude Platform on AWS for the browser and computer toolsets**

Teams on AWS have two places to run the browser and computer use SDK toolsets, the beta Python and TypeScript classes that connect Claude to a browser or desktop you supply. Both Amazon Bedrock and Claude Platform on AWS offer them through the Messages API, but their model lists differ, so the model you need can settle the choice.

**You need a Claude Mythos model.** Choose Amazon Bedrock, which lists Mythos 5.1 and Mythos 5. Claude Platform on AWS has no Mythos model for these toolsets. Mythos 5.2 appears on neither list.

**You need Claude Fable 5.2, Opus 5.6, or Sonnet 5.6.** Choose Claude Platform on AWS. All three are listed there and are absent from Bedrock.

**You need Claude Fable 5.1 or Fable 5.** Either platform lists them.

**You may move to another cloud later.** Pick among Claude Opus 5.5, Opus 5, Opus 4.8, Sonnet 5.5, Sonnet 5, and Haiku 5.5. These six appear on both AWS lists and on the list of every other supported platform.

The complete lists are these:

| Platform | Models in beta |
| --- | --- |
| Amazon Bedrock | Fable 5.1, Mythos 5.1, Fable 5, Mythos 5, Opus 5.5, Opus 5, Opus 4.8, Sonnet 5.5, Sonnet 5, Haiku 5.5 |
| Claude Platform on AWS | Fable 5.2, Fable 5.1, Fable 5, Opus 5.6, Opus 5.5, Opus 5, Opus 4.8, Sonnet 5.6, Sonnet 5.5, Sonnet 5, Haiku 5.5 |